**A teammate told me our meeting bot may need a "ZAK." What is that, and how long does one last?**

ZAK stands for Zoom Access Key. A ZAK token is a short-lived credential proving that your bot or app is authenticated as a specific Zoom user, and you generate it through the Zoom REST API. Its TTL (time to live) is configurable and is typically 1-2 hours, according to the bot authentication reference in the Zoom plugin from Anthropic's knowledge-work-plugins repository. Its job differs from that of the JWT signature: the signature authenticates your application to use the Zoom Meeting SDK and is needed on every join, while the ZAK token establishes a user identity and is needed only in some situations.